**Q: I've drafted about 12,000 characters of instructions for an agent in my Claude Code plugin. I figured only the description had a length limit and the system prompt could run as long as I like. True?**

No, the system prompt has a limit too, and your draft is over it. The validation rules in the plugin-dev agent-development skill (anthropics/claude-plugins-official) say that an agent's system prompt, the Markdown body of the agent file, must be 20-10,000 characters long. The range the skill calls best is much shorter, at 500-3,000 characters. For structure, it asks for clear responsibilities, a clear process and a clear output format. A 12,000-character draft needs to lose at least 2,000 characters to meet the rule, and 9,000 to reach the recommended range.